**Duplicate text after the full message shows up**

*My Python UI for Claude Managed Agents prints the live preview, then appends `agent.message`, so users see the reply twice. I thought that event was just the last fragment?*

It isn't a fragment. The buffered `agent.message` carries the complete content and is the record that replaces and closes the preview. Pop the stored snapshot from your `previews` dictionary (keyed by event ID), pass it to the Python SDK helper with the event, and render the result in place of the preview:

```python
case "agent.message":
    preview = accumulate_managed_agents_event(
        previews.pop(event.id, None), event
    )
    text = "".join(block.text for block in preview.content)
```

Previews from event deltas, a beta feature, are best effort. Their text is a prefix of the final text and can stop short when the server sheds deltas under load.